# Glossary of session creation errors for async tools

Claude Managed Agents is in beta and uses the header `managed-agents-2026-04-01`. A request that creates a session sets async tools through the `async_tools` field. The entries below define the strings a developer meets when that request comes back with status 400.

**`async_tools_unsupported`.** The error code shared by the next two entries. The code alone doesn't identify the cause, so read the message too. Whichever message arrives, creating the session without the `async_tools` field clears the error.

**`does not support async tools`.** Part of a message that names a model lacking async tools support. The named model may be the one the agent uses once configuration overrides are applied. It may also belong to a predefined agent on the agent's list, including one that the session would never start. The advisor's model is outside the check. Picking a supported model is the alternative to dropping the field.

**`is not available for this session`.** Part of a message saying that Anthropic doesn't offer async tools to this caller or for this session configuration, or has withdrawn the offer. Contacting support is the alternative to dropping the field. A withdrawal for new sessions doesn't take async tools away from sessions that already exist.

**`"async_tools": null`.** A request value that the API refuses with a 400.

**`{"type": "disabled"}`.** The accepted value for switching async tools off explicitly. It is also what the response reports for any session created without async tools, whether the request sent this value or left the field out.